`WaitForAuthenticationWithProgress(int timeoutSeconds = 30)` is an example in the Windows Meeting SDK authentication guide of the Zoom plugin for Claude (`anthropics/knowledge-work-plugins`). It loops until the global flag `g_authenticated` or `g_exit` is set. Each pass pumps the Windows message queue and then sleeps 100 ms. Every 5 seconds it prints "Still waiting...", and it returns false once the timeout is reached, which is 30 seconds by default.

```cpp
while (!g_authenticated && !g_exit) {
    MSG msg;
    while (PeekMessage(&msg, NULL, 0, 0, PM_REMOVE)) {
        TranslateMessage(&msg);
        DispatchMessage(&msg);
    }
    // progress output and timeout check
    std::this_thread::sleep_for(std::chrono::milliseconds(100));
}
```